**Q: We're on Claude Enterprise and have had Microsoft 365 connected for ages, but Claude won't post to Teams. Why?**

The age of your setup is a likely cause. The Teams write tools in Claude's Microsoft 365 connector, which send chat messages, post or reply in channels, and start new chats, launched in September 2026. If your organization added the connector before that launch, these tools may be blocked by default until your admin turns them on. On Team and Enterprise plans, the admin can set each Teams write tool separately, so ask about the specific action you need. On or after December 9, 2026, write tools still blocked by default will be turned on and set to Needs approval, unless the admin set them, or the whole connector, to Blocked.